**First turn still pauses after the MCP wait is set to zero**

A Claude Agent SDK session can still hold its first turn for MCP (Model Context Protocol) servers after the wait has been set to `0`. One reason is a still-connecting named server, such as one with a tool in `allowedTools`, which keeps an allowance of up to 2 seconds that no setting below `2000` reduces. Another is an SDK server running in-process, allowed `MCP_TIMEOUT` for each connect attempt. The third is a `permissionPromptToolName` server, allowed up to `MCP_TIMEOUT`. These are the three exceptions to `CLAUDE_CODE_MCP_STARTUP_WAIT_MS`, the variable available from Claude Code v2.1.274.